Operators of the Claude Tag Custom Gateway sample have to weigh two outcomes of an issuer outage. Staying available through a longer outage calls for trusting fetched signing keys for longer. Reducing how long a withdrawn key is still accepted while the issuer is unreachable calls for trusting them for less time. The constant that sets this balance is the key age limit, `MAX_KEY_AGE_SECONDS`, found in `gateway/constants.py`.